# Network reference: three connectivity behaviors in Claude Desktop third-party deployments

Third-party (3P) inference deployments of Claude Desktop gained three network-related changes in September 2026. Each entry states what the change controls and where its limits are.

## IPv6 for the Cowork workspace VM
- **Setting:** `coworkVmIpv6Enabled`, added in v1.52386.0 (2026-09-10).
- **Platforms and default:** macOS and Windows; off by default.
- **Effect:** the VM receives an IPv6 address and route, which lets the agent's tools reach IPv6-only hosts over the device's own IPv6 connectivity.
- **Limit:** hostname access remains under `coworkEgressAllowedHosts`.

## Microsoft 365 tokens and tenant network policy
- **Setting:** `continuousAccessEvaluation` in the Microsoft 365 entry of `managedMcpServers`, added in v1.49585.0 (2026-09-08).
- **Default:** `enabled`.
- **Effect:** the bundled connector asks Microsoft for Continuous Access Evaluation tokens, whether the user signs in through the OS sign-in broker or the browser. A token may last up to about 28 hours. It is revoked within minutes if a tenant network policy no longer allows it or an administrator revokes sessions.
- **Alternative:** `disabled` keeps standard one-hour tokens on all sign-in paths.

## Connection test and TLS client certificates
- **Release:** improved in v1.52386.0.
- **Case:** the gateway requires a client certificate and the device lacks one.
- **Before:** the test reported the model as rejected.
- **After:** the result explained that the device did not present a certificate the gateway accepts and that the connection therefore could not be tested.